A developer building an email-drafting tool on the Claude API has written two model replies into the prompt, a common amount. Expanding that set to 20+ high-quality replies that differ widely from one another, and adding a full list of instructions and procedures, can improve performance further. This detailed-instruction-set pattern is a recommended use of prompt caching, which reduces processing time and cost for content repeated across requests.